**Q: If a CoCounsel Legal deep research job fails, I assume Claude is meant to retry quietly, or else paste the raw error fields at me. Is that how the skill works?**

Neither is correct. When a status check returns the status 'failed', the `cocounsel-legal:deep-research` skill tells Claude to stop and report what went wrong. Claude takes the contents of the response's `error_type` and `failure_reason` fields and explains them in plain language, without exposing those field names to you.

The successful case follows a different branch. If the status check returns `is_terminal` as true and the status is 'complete', Claude is told to fetch the Westlaw Deep Research report using the `conversation_id`, the identifier it saved when the research began. Any other response means sleeping and polling again.